**Moving from a prompt hook to a subagent**

Anyone who has written a Claude Code prompt hook already knows nearly all the fields needed for a hook that investigates with a subagent. Writing `$ARGUMENTS` in the prompt marks where the event's input JSON goes. Two things change: the default timeout is the handler's own, and `continueOnBlock`, the prompt hook option that continues after a block instead of ending the turn, doesn't exist. Putting `"agent"` in the `type` field selects this experimental handler, the agent hook.

```json
{
  "type": "agent",
  "prompt": "Verify that all unit tests pass. $ARGUMENTS"
}
```